How does a developer make an agent think more deeply, or more cheaply, in Claude's Managed Agents? A token count for reasoning is not the answer, because Managed Agents gives developers no extended thinking setting, which rules out choosing a `budget_tokens` value as a Messages API request would. Managed Agents picks the thinking mode itself according to the model in use. The control left to the developer is effort, and it goes on the agent's model.